**Q: I'd like to break our Cowork usage down by operating system and chip type. Do I have to tag machines myself, or do the events already say what they ran on?**

The events already say it. Cowork exports all of its OpenTelemetry events with resource attributes that describe the host:

- `host.arch` is the host architecture, for example `arm64`.
- `os.type` is the operating system type, for example `darwin`.
- `os.version` is the operating system version string.
- `process.owner` is the operating-system login name.

Group by `os.type` and `host.arch` for the breakdown you describe, and add `os.version` for finer detail. Keep in mind that `process.owner` is the login name from the operating system. OpenTelemetry monitoring for Cowork is available on Team and Enterprise plans.